The primary thread's stream in a Claude Managed Agents (beta) session with async tools immediately shows any subagent call that waits on the developer. A result that the server writes for that call goes to the subagent's stream. If the server closes the call or the developer denies it, the primary stream also gets a copy of the error result, though an archived subagent thread might mean no copy. Because the copy can arrive before the call's event, don't start a call that already has a result.